During code review on a language-learning app, a new teammate notices that each lesson prompt now travels to Anthropic twice: once to be measured and once to be answered. He asks, out of curiosity, how the measuring call stands on data retention, and nobody on the team remembers.

The measuring call is token counting, the Claude Platform feature behind the `messages/count_tokens` endpoint. It determines the number of tokens in a message before the message is sent to Claude. Token counting is eligible for zero data retention, abbreviated ZDR.

The eligibility comes with an exception: restrictions apply to Covered Models. The accurate answer for the teammate has two parts. The feature is ZDR eligible, and whether a restriction applies depends on whether the model named in the counting request is one of the Covered Models.